**Q: I'm an admin. Where do I control which results Claude holds back when people use their own claude.ai tools in Slack?**

Go to `claude.ai/admin-settings/claude-tag`, look under **Claude's access**, and open the **Personal connectors** tab. There, on Team and Enterprise plans, an admin manages what Claude holds for review. The tab concerns personal connectors, meaning the tools each user adds to their own claude.ai account, such as email or a calendar, which Claude Tag can offer to use for that user's requests in a Slack channel. Holding a result for review means that Claude shows it to the requesting user before anything posts to the channel.